**Checking a household's accounts against its estate plan**

An advisor heading into a client meeting may need to know whether the household's accounts match what its estate plan intends. Anthropic's Claude for Financial Advisors plugin, whose files are at anthropics/claude-for-financial-advisors on GitHub, includes a skill built for that question. It assembles an estate and tax brief for the household that is ready to take into the meeting, and its name is estate-and-tax-brief.